**Contents of the hand-over comparison**

The hand-over comparison that ends a measured latency search on a Claude API workload places the two results, their ties and the baseline (the current setup) next to each other. For each it gives seconds at the chosen percentile, the second wait where one exists, quality, cost per task and the number of full passes. Beneath each result sits every kept change's share, meaning the effect of removing it alone. A change that was never removed because the search ended early shows its own measured ratio instead, labeled as that. No extra runs are billed merely to complete the report.